**Getting previews on `AskUserQuestion` options (TypeScript Agent SDK)**

Previews on the options of the built-in `AskUserQuestion` tool are opt-in: unless an app asks for them, Claude does not produce the `preview` field. An app built with `@anthropic-ai/claude-agent-sdk` requests them by choosing a content format, either Markdown (`"markdown"`) or HTML (`"html"`). The choice is made in `askUserQuestion.previewFormat`, which belongs to `ToolConfig`, the TypeScript Agent SDK's type for built-in tool behavior.

```typescript
// a ToolConfig value that turns on HTML previews
const config = { askUserQuestion: { previewFormat: "html" as const } };
```